Support tickets pile up for an IT administrator at a design agency. Staff try to add the company's private plugin marketplace with `/plugin marketplace add` in Claude Code, and many have no working git credentials on their machines.

The agency is on a Team plan, so another route is open. On a Team or Enterprise plan, a marketplace can be distributed through the **Marketplaces** tab or page in **Organization settings** on claude.ai. This organization sync reads the repository through the organization's GitHub or GitLab connection on claude.ai, so each person's git credentials play no part.

She should check the repository first, because sync is stricter than the add command. On github.com and gitlab.com the repository must be private or internal, only some plugin source types are accepted, and a plugin with a top-level `bin/` directory is rejected.